**Old emails persisting in Claude after a OneLogin mapping fix**

Correcting an attribute mapping in OneLogin doesn't by itself change records already provisioned to Claude, since incremental syncs leave existing records untouched. Admins of Enterprise plans and Console organizations using SCIM must therefore force a full sync. A single person can be refreshed by opening Users → [User] → Applications, finding the Claude app and choosing Re-provision. The whole app is refreshed from its Provisioning tab with Re-sync or Sync All. If nothing seems to start, try removing the affected people from the app and assigning them again.